**Q: Did the downgrade wipe our agents' work? A session that had a whole repository checked out now can't see it in `/workspace`. We went back to 0.16.0 of self-hosted Claude Managed Agents with Docker Compose.**

The repository is still on disk. Releases 0.16.x and earlier don't mount session volumes, which hold a session's `/workspace` files, so the agent can't see what was there before. You can copy the files out of the volume.

Anything that an agent writes while you run those releases lasts only until the sandbox stops. And before you upgrade again, copy the volumes of sessions that were archived, deleted, or lost in a restore, because the upgrade deletes them even with idle cleanup off. This recovery is possible only on Docker Compose.